Re-running failures at higher effort is a Claude Platform cost technique: a first pass runs at one effort level, and only the failed tasks run again at `high`. Anthropic computed four policies task by task from its September 2026 Claude Opus 5.5 runs on a SWE-bench Pro coding subset. Starting at `low` was cheapest, solving 96.4% to 97.5% across run pairings for about $0.17 USD. Starting at `medium` solved 96.0% to 97.1% for about $0.24 USD. A `high` pass repeated on its own failures reached 96.9% for $0.31 USD, and running everything at `high` reached 94.8% to 95.8% for $0.29 USD.